A GitLab pipeline started by a web or API trigger can carry a context payload, and the job that runs Claude Code reads it from variables. In the beta integration Claude Code for GitLab CI/CD, these are the `AI_FLOW_*` variables, namely `AI_FLOW_INPUT`, `AI_FLOW_CONTEXT` and `AI_FLOW_EVENT`. The first one appears in the prompt of the quick-setup job, ahead of a fallback text:

```bash
-p "Task: ${AI_FLOW_INPUT:-'Review this MR and implement the requested changes'}"
```